Web search, once added to a Claude API request as a tool, runs as a loop inside that request. A supported model such as `claude-opus-5-6` determines from the prompt when a search is needed. The API performs the search and hands the results to the model, and that exchange can happen several times before the request ends. The final response, with cited sources, is given at the end of the model's turn.